# Streaming stall timers in Claude Code

Claude Code guards streaming responses with two idle watchdogs, timers that close a connection once it has stalled. One works at the event level and one at the byte level. A separate first-byte deadline limits how long a streaming request waits for the first byte of its response, and it runs only on some connections.

The **event-level watchdog** is on by default for every provider. `CLAUDE_ENABLE_STREAM_WATCHDOG=0` forces it off, and `1` forces it on.

The **byte-level watchdog** has defaults that depend on the connection. With `CLAUDE_ENABLE_BYTE_WATCHDOG` unset, it runs on direct Anthropic API connections, on Claude Platform on AWS connections, and on streaming responses from gateways reached through `ANTHROPIC_BASE_URL` or `ANTHROPIC_AWS_BASE_URL`. A value of `1` forces it on. A value of `0` forces it off and also turns off the first-byte deadline wherever that deadline runs.

Amazon Bedrock has its own switch. On Bedrock `vnd.amazon.eventstream` responses the byte-level watchdog is off until `CLAUDE_ENABLE_BYTE_WATCHDOG_BEDROCK=1` is set, which also enables the first-byte deadline on Bedrock streaming requests.

Both watchdogs take their timeout, in milliseconds, from `CLAUDE_STREAM_IDLE_TIMEOUT_MS`, with three qualifications:

- An explicitly set value has a floor of `300000` (5 minutes). Lower values are clamped silently, to absorb extended thinking pauses and proxy buffering.
- The byte-level watchdog caps the value at 30 minutes.
- `CLAUDE_BYTE_STREAM_IDLE_TIMEOUT_MS` takes precedence for the byte-level watchdog.

The first-byte deadline is set in milliseconds with `CLAUDE_STREAM_FIRST_BYTE_TIMEOUT_MS`. Claude Code clamps and extends that value, so the effective deadline can differ from the number supplied.